`inferenceBedrockRegion` and `inferenceBedrockSsoRegion` are two separate string keys in Claude Desktop on 3P (third-party inference) with Amazon Bedrock. `inferenceBedrockRegion`, available since version 1.2581.0, sets the AWS region for the Bedrock runtime endpoint. `inferenceBedrockSsoRegion`, available since version 1.6259.0, sets the IAM Identity Center home region used for in-app AWS sign-in. The values can differ, for example `us-west-2` for the first key and `us-east-1` for the second.